**Short on time before sharing my Agent Skill. Which part deserves the most polish?**

*The instructions run to several pages and I can't review all of them today.*

Start with the two metadata fields, `name` and `description`. An Agent Skill is a set of instructions in a `SKILL.md` file, plus any bundled files, that Claude loads when it becomes relevant. Claude decides whether to trigger the Skill for the current task by looking at those two fields, so they are particularly critical. At startup only this metadata is pre-loaded, and the rest of `SKILL.md` is read after the Skill becomes relevant.

Reread both fields and check that they answer two questions clearly: what does this Skill do, and when should it be used?